**Reporting EMA interoperability results in MCP**

Implementers who have paired an identity provider, a client and an authorization server using the Model Context Protocol's Enterprise-Managed Authorization (EMA) extension have two places to share progress: a deployment-report slot on the Auth IG Call, or the EMA interop thread inside the `#auth-ig` Discord channel. Posting in `#enterprise-managed-auth-ig` is no longer possible, because that channel was archived read-only when the EMA Interest Group was merged into the MCP Authorization Interest Group.